**Q: In the Claude Cookbook's instant compaction example, does the limit check come before or after the new user message is added? I'd also expect `compact()` to be the slow part.**

The check comes first, and `compact()` isn't slow. The `chat()` method of `InstantCompactingChatSession`, in the "Session memory compaction" recipe for the Anthropic Python SDK, adds an estimate of the incoming message's tokens to the current context size and compares the total with `context_limit` (default 12000). It appends the message afterward:

```python
if self.current_context_window_tokens + estimate_tokens(user_message) >= self.context_limit:
    self.compact()
self.messages.append({"role": "user", "content": user_message})
```

When `compact()` is triggered, the session memory, a summary of the conversation, has already been built in the background. The method just swaps it in instantly.